A 3D printing service exposes its printers to an agent through a custom tool, meaning a tool whose calls the service's own code answers. A print takes a long time, and the developer wants the agent to know when the job reaches the halfway point. The first idea is to return a partial result now and a final result later.

That won't work in Claude Managed Agents (beta, header `managed-agents-2026-04-01`). In a session with async tools, a custom tool can't send progress while it runs, because a call has only one result. The way to give the agent an update is a `user.message` event, for example "The bracket print is half done." The primary thread reads that message, even if a subagent made the print call. The single result is kept for the end of the job.